Picking a Claude model for an application that needs to read and change files does not narrow the options, since no model is excluded from that capability. A project can call `claude-opus-5-6`, `claude-sonnet-4-6` or `claude-haiku-4-5-20251001` and have file viewing and editing on any of them. The capability is offered through the Messages API, and the feature that provides it on all models is the text editor tool.